**Q: First week with the Anthropic Python SDK. My `claude-opus-5-5` calls use fast mode. If one gets refused, can the client pass it to Opus 4.8 at normal speed and tell me who answered?**

A: Yes. Add `BetaRefusalFallbackMiddleware` to the client, which gives you client-side fallback, and set the entry's `speed` to `None`. That removes `speed` from the retry, so Claude Opus 4.8 runs at standard speed.

```python
from anthropic import Anthropic, BetaRefusalFallbackMiddleware

client = Anthropic(
    middleware=[
        BetaRefusalFallbackMiddleware([{"model": "claude-opus-4-8", "speed": None}]),
    ],
)

response = client.beta.messages.create(
    model="claude-opus-5-5",
    max_tokens=1024,
    speed="fast",
    messages=[{"role": "user", "content": "Explain how password hashing works."}],
)
print("Served by", response.model)
```

The call goes through `client.beta.messages.create`, and `response.model` shows which model served the response. Use `None` here rather than `"standard"`.